**Continuing a paused turn with Claude**

After a beta Messages API response has paused at a limit such as `max_tokens` or the server timeout, its `stop_details.resumption` indicates whether a token can continue the turn. To carry on, copy that token into the follow-up request. If the response stopped because of a refusal, note that the token is meant for a different model. The value belongs in the `token` field of `resumption`, next to `"type": "enabled"`.

```json
"resumption": {
  "type": "enabled",
  "token": "<token from the paused response>"
}
```